**Where does the `echo` in my tunnel URL come from? I assumed it was the name of a tool.**

It isn't a tool name. The sample server's tool is `hello`, while `echo` is a subdomain that the proxy config defines. With MCP tunnels on Claude Platform (research preview), every entry under `routes` in `config/mcp-proxy.yaml` pairs a subdomain name on the left with an upstream MCP server URL on the right. The Docker Compose quickstart has one entry:

```yaml
routes:
  echo: http://hello-mcp:9000
```

Read it as "traffic for the `echo` subdomain goes to the `hello-mcp` container on port 9000." That pairing is why Claude reaches the sample server at `https://echo.<your-tunnel-domain>/mcp`, although nothing listens on a public port.